Effort-level comparison, in which one prompt is sent to Claude at each effort level to compare tokens and time, has stable status on these platforms:

- Claude API
- Amazon Bedrock
- Amazon Bedrock (bedrock-runtime)
- Claude Platform on AWS
- Claude Models on Google Cloud (Anthropic managed)
- Claude Models on Google Cloud (Google managed)
- Microsoft Foundry

It is also eligible for ZDR (zero data retention), with restrictions that apply to Covered Models.